**Shadow mode** applies to everything that Inference hooks (Claude Enterprise) check, with no files-only variant. In this **Mode**, your AI security server returns verdicts and a deny blocks nothing. Selecting it to try rules for the beta file checks therefore also ends blocking of prompts and tool calls for as long as the trial lasts. Write down your current **Mode** before you switch, and set it back once the server's records look right.